Lab technicians at a materials startup want a chat command that ends a misconfigured analysis run. The bot lives on an admin server, far from the machines that execute the agent's tools, and is written in Python.

For self-hosted Claude Managed Agents (beta, header `managed-agents-2026-04-01`), the bot stops the run's work item, the queue entry that a worker is handling for that session:

```python
import os

import anthropic

client = anthropic.Anthropic()

work = client.beta.environments.work.stop(
    os.environ["ANTHROPIC_WORK_ID"],
    environment_id=os.environ["ANTHROPIC_ENVIRONMENT_ID"],
)
print(work.state)
```

The work ID is positional and `environment_id` is a keyword argument. Because this code runs in operations tooling rather than on the worker host, `ANTHROPIC_WORK_ID` isn't set automatically; the bot must set it to the target work item's ID, found through List Work Items with the environment key. By default the item moves to `stopping` first.